**My Linked billing app has a `localhost` callback for development. Does that break the domain check, and can I edit it freely once the app is live?**

It doesn't break the check. With Linked billing (Claude Platform OAuth, beta), redirect URIs on `localhost`, `127.0.0.1`, or `[::1]` count as local. They are exempt from being on the homepage's domain, and the Claude Console skips them when it checks for proven domains.

Editing one on a live app has a cost, though. The change still goes to Anthropic's review, and until it's approved only test users can make new connections. Organizations with invoiced billing, where Anthropic invoices API usage, are the exception: changes to their live apps aren't reviewed.